**Design note: runbook areas for a team that offers EFS to its customers**

Our operations runbook for Enterprise Frontier Safeguards (EFS) groups recurring customer work into four areas. We are the platform in this arrangement: customers get EFS through us, and Anthropic can withdraw any customer's approval.

**Buckets.** This area owns three tasks: finding buckets, reusing a workspace that is already linked, and reviewing the setup files. It also records whether we or the customer holds each bucket, because that decides who reviews Safety Cases.

**Status.** A scheduled job retrieves every customer's user profile and reads `programs.efs`. The `user_profile.program_status_updated` webhook event, available only on Claude Platform, prompts an earlier check. It does not report every change, so the schedule stays in place.

**Safety Cases.** For buckets that we hold, reviewers narrow the poll with the `user_profile_id` query parameter. That filter can miss a case, so a second pass lists without it and matches `transcripts[].user_profile_id`. A case naming one customer's profile can include other customers' messages, so we keep only the messages sent with that customer's profile before showing it to them.

**Ending EFS.** The available actions are moving the customer's traffic, taking off the eligibility mark, and deleting the user profile. The status job connects to this area in two ways:

| Reading | Runbook response |
| --- | --- |
| `programs.efs.status` is `rejected` | Move the customer's traffic off EFS. |
| `programs.efs` is `null` after we removed the mark | Treat it as expected. |

Customers who get zero data retention (ZDR) instead of EFS follow the rules for stopping ZDR in place of the `rejected` row. We log every mark removal, because a `null` value with no removal on record means that the customer has no status and needs troubleshooting.